**The Spend caps section**

The **Spend caps** section of a billing account, on the Billing page of Claude for Government's tenant admin area, is where a tenant administrator limits what an organization can spend from that account. The administrator clicks the organization's row to expand the editor, enters a dollar amount for the **5-hour cap**, the **7-day cap**, or both, and clicks **Save caps**.